**Finance wants Claude spend on our Google Cloud Marketplace bill, and our platform team wants access managed in IAM. I want Anthropic to be the one running the API. Is that combination possible?**

Yes, that combination is Claude Models on Google Cloud (Anthropic managed). Anthropic operates the Claude API behind it, and you reach it through a Google Cloud project. Your applications authenticate with Google credentials, Google Cloud IAM (Identity and Access Management) decides who has access, and usage is billed through Google Cloud Marketplace.

Check the words in parentheses when you choose. The similarly named Claude Models on Google Cloud (Google managed) is Claude on Vertex AI, which Google operates, so it doesn't meet your requirement that Anthropic run the service.